**`BetaServiceAccount` response from Update Service Account (Claude API, beta)**

`BetaServiceAccount` is the object that the Update Service Account endpoint returns. It describes a service account, a named non-human identity within the caller's organization. An example 200 response has `type` set to `"service_account"`, an `id`, the name, description and role, and a timestamp plus actor ID for creation, update and archiving.

```json
{
  "id": "svac_01SDCCSbTxrXDpWc1phhtcfK",
  "archived_at": "2019-12-27T18:11:19.117Z",
  "archived_by_actor_id": "archived_by_actor_id",
  "created_at": "2024-10-30T23:58:27.427722Z",
  "created_by_actor_id": "created_by_actor_id",
  "description": "description",
  "name": "ci-deploy-bot",
  "organization_role": "admin",
  "type": "service_account",
  "updated_at": "2024-10-30T23:58:27.427722Z",
  "updated_by_actor_id": "updated_by_actor_id"
}
```